A 403 error is what a script gets from the Claude for Government Compliance API or Analytics API when its admin API key reads only the other one. A key limited to **Usage and cost reports**, for instance, is refused by the Compliance API. Since a key's read choices can't be changed after creation, a tool that needs both APIs on one key needs that key created with both choices selected.